# Option+Tab for Claude artifacts in Safari

Option+Tab is the replacement for Tab when you navigate Claude artifacts by keyboard in Safari and Tab skips buttons and links. Tab is normally the key that reaches an artifact in the conversation, steps through the buttons in the artifact panel's header, and moves into the artifact. If Safari passes over those buttons or links, press Option+Tab instead.